A sales director at a software reseller receives a confidentiality agreement from a prospective partner. It seems long, and she suspects it restricts more than the sharing of information.

The `triage-nda` skill in Anthropic's legal plugin gives Claude a list of problematic provisions to flag in an NDA (non-disclosure agreement). An NDA should not contain employee non-solicitation provisions or non-compete provisions. It should not impose exclusivity, which restricts either party from entering similar discussions with others. Standstill or similar restrictive provisions are also flagged, unless the context is M&A (mergers and acquisitions). The NDA should grant no intellectual property rights, so any IP assignment or license is flagged. Audit rights are on the list too, since the skill calls them "Unusual in standard NDAs."

She can run `/triage-nda` and upload the file, link to it, or paste the text. Qualified legal professionals should review the analysis before she relies on it.